Claude Platform keeps a single document, "Model IDs and versioning", for explaining how Claude models are named. It describes the workings of three things: model IDs, aliases and pinned snapshots. A model ID is the string that identifies a model on a platform, for example `claude-opus-4-8` for Claude Opus 4.8 on the Claude API. The document's address is https://platform.claude.com/docs/en/about-claude/models/model-ids-and-versions, and one visit covers all three topics.